**First time embedding Zoom here! I'm using Client View from the Zoom Meeting SDK for Web. Should I add a container div to my HTML for the meeting to render into, and delete it afterwards?**

You should do neither. Client View, the full-page Zoom interface rendered by the `ZoomMtg` global object, adds its own DOM elements automatically. There are two of them: `#zmmtg-root` is the main meeting container, and `#aria-notify-area` is used for accessibility announcements.

The zoom-meeting-sdk-web-client-view skill in the partner-built Zoom plugin for Claude gives a direct warning about both elements: "Do NOT manually create or remove these." Leave them out of your own markup, and keep your cleanup code from deleting them.